**Q: A seller wants to know what to ask for their house. Does the Turbooffice plugin for Claude have anything for working out a price?**

The `cma` skill is built for this. In TurboOffice, a CMA means pricing a home from the sales around it, and this skill of the Turbooffice plugin runs one. You can ask for it by name or simply ask the pricing question. The plugin's listing in the Claude marketplace gives two sample requests: "run a CMA on 117 Terrace Dr" and "what should we list the Loridans house at?"